The `/comp-analysis` skill in Anthropic's HR plugin picks its data sources according to what is connected. With `~~compensation data`, the skill's placeholder for a compensation data connector, Claude is told to pull verified benchmarks. Without it, Claude is told to use web research, public salary data and context provided by the user. In both cases the instruction is the same: "Always note data freshness and source limitations".